**Q: Did Nevis just go by public benchmarks when it chose Anthropic's models for its AI agents?**

The evidence Nevis describes is its own. Philipp Burda, CPO of the wealth management AI platform, said Anthropic's models outperformed other models on Nevis's "internal, tailor-made evaluations." The company developed a targeted set of synthetic evaluation datasets that closely approximate financial advisers' day-to-day tasks and processes. Burda said the result did not surprise the team, because the work of Nevis's AI agents "requires a combination of strong logical reasoning capabilities and deep finance domain expertise," and in his view Anthropic's models excel at both. Nevis selected Claude Opus 4.5 and Claude Haiku 4.5, and Burda said it uses Claude models in its production agentic pipelines.